# Four mistaken beliefs about MCP tunnel server certificates

These corrections concern Claude Enterprise MCP tunnels that run on certificates you issue from your own certificate authority (CA). Tunnels whose server certificate comes from the setup component are handled differently: there you check that renewal runs, and the manual add, check and renew tasks don't apply.

**"Something will renew it before it lapses."** No job renews a server certificate that you issued. Requests fail when it expires, so renewal before the expiry date is up to you. Adding a hostname is the other reason to renew.

**"Renewal means restarting the proxy."** The proxy loads the new certificate itself, and no restart is needed.

**"A healthy stack proves that the certificate is good."** The proxy can't detect a certificate that the tunnel doesn't trust. The tunnel stack can therefore look healthy while each request fails. Check every certificate that you issue before deploying it, and stop a renewal if the new certificate doesn't pass.

**"Any way of replacing the files works."** On Docker Compose, the proxy doesn't see a file that `mv` or `install` replaced. Copy over the old files with `cp`, from the deployment directory, replacing `/path/to` with the directory that holds the new ones:

```bash
sudo cp /path/to/tls.key data/tls.key && sudo cp /path/to/tls.crt data/tls.crt
```

Someone who has already used `mv` or `install` can recover. When the `mcp-proxy` log shows neither `TLS certificate reloaded` nor a failure, create both containers again, and they start with the new files.